Run a file, read its output, edit one line, run it again: that routine repeats across six workshop programs on Claude developer platform features. The line to edit sits near the top of each file and is marked `CHANGE ME`. Because every program is one standalone Python file calling the plain Messages API, with only the SDK to set up and no framework, falling behind is fine and any file can be skipped. This is how the Building blocks code-along in `anthropics/cwc-workshops`, Anthropic's Code with Claude workshop repository, is organized.